`e.status_code` holds the HTTP status of a failed Claude Messages API request once `anthropic.APIStatusError` has been caught in the Anthropic Python SDK. Failures use 4xx or 5xx codes and return error details about what went wrong in processing. A 429 says the rate limit was exceeded, and a 500 says a server error occurred.

```python
try:
    response = client.messages.create(
        model="claude-opus-5-6",
        max_tokens=1024,
        messages=[{"role": "user", "content": "Hello!"}],
    )
except anthropic.APIStatusError as e:
    match e.status_code:
        case 429:
            print("Rate limit exceeded")
        case 500:
            print("Server error")
```